**Passing a file without converting it first**

Mateo automates invoice intake for an accounting practice in Java. Some invoices sit on disk and others arrive as streams from a mail gateway. He wrote an adapter class whose only job is to reshape them before handing them to Anthropic's client library.

Anthropic Java SDK 0.7.0, released on 2025-03-06, began accepting `InputStream` and `Path` for file params, the request parameters that carry a file. `Path` is Java's type for a file system location and suits the invoices on disk. `InputStream` is Java's type for a stream of bytes and suits the ones from the gateway.

Mateo upgrades to 0.7.0 and passes either type directly. Because he is coming from 0.5.0, he also crosses 0.6.0 (2025-03-05), whose breaking change refactored the multipart form-data implementation.